A translation prompt might hold the task, notes about the audience, a few samples and the text that changes with every request. Once that many kinds of content are mixed, it helps to mark where each begins and ends. For current Claude models (Claude 4.6 and later, and Claude Haiku 4.5), wrapping every kind in a separate tag lowers the risk of misinterpretation: the task can go in `<instructions>`, the audience notes in `<context>` and the changing text in `<input>`. This is the technique of structuring prompts with XML tags.